**Old but official, or old and superseded: a comparison**

Two documents of the same age can be treated very differently by the discover-brand skill in Tribe AI's Brand Voice plugin for Claude Cowork. The difference lies in whether a document is AUTHORITATIVE or STALE.

| | AUTHORITATIVE | STALE |
|---|---|---|
| Meaning | Official, approved brand documentation | Outdated content superseded by newer versions |
| Trust weight | 1.0, the highest | 0.1, flag for review, do not rely on |
| Example | "Acme Corp Brand Guidelines v3.2.pdf" | "Brand Guidelines v1.0" when v3.2 exists |

An AUTHORITATIVE document is recognized as a published style guide or brand book, by C-suite or marketing leadership authorship or approval, by its place in an official "Brand" folder or Confluence space, by version numbers or approval dates, or because other documents refer to it as "the brand guide". STALE signals are the existence of a newer version, pre-rebrand origin after a rebrand, an explicit deprecation mark, or more than 2 years without updates.

Official brand guides have no hard recency cutoff and remain valid regardless of age unless explicitly superseded by a newer version. Age also feeds the recency factor, weighted at 30% because newer sources more likely reflect the current voice: 1.0 for an update within 6 months, 0.7 within a year, 0.4 within 2 years and 0.1 beyond that.

In a conflict the newer source prevails, except where the older one is explicitly marked as the "official" guide. The latest version of a document is always preferred, and non-AUTHORITATIVE sources older than 12 months get flagged in the discovery report.